**I'm putting an internal load balancer in front of Claude apps gateway on Cloud Run. I have to switch ingress to `internal-and-cloud-load-balancing` for that, don't I?**

You don't. Cloud Run's `internal` ingress setting already accepts traffic from internal Application Load Balancers, so `--ingress=internal` can stay. All that `internal-and-cloud-load-balancing` adds is external Application Load Balancers, and their public addresses are rejected by the `/login` private-network check anyway.

What you do need is to provision the internal Application Load Balancer yourself, since Cloud Run doesn't create it, and give it an internal DNS name and a certificate. Then set `listen.public_url` in `gateway.yaml` to that hostname, as the Google Cloud worked example does:

```yaml
listen:
  public_url: https://claude-gateway.internal.example.com
```